**How to list RBAC Groups and read their roles with the Anthropic Terraform provider**

These steps use `anthropic_rbac_groups`, a data source in the Anthropic Terraform provider, which is in public beta. The data source returns RBAC (role-based access control) Groups in a read-only list called `items`.

1. **Install the provider.** Running `terraform init` installs it from the Terraform Registry for any configuration that uses `source = "anthropics/anthropic"`. That is the only official address. A provider runs with access to your Anthropic credentials, so one installed from another address could read them.

2. **Decide how many groups to fetch.** The only argument is the optional Number `max_items`. Omitting it fetches every item, and so does the value 0. The block below fetches at most 25:

```hcl
data "anthropic_rbac_groups" "example" {
  max_items = 25
}
```

3. **Read `role_ids` on each entry.** This attribute is a List of String containing the RBAC Role IDs attached to that group.

4. **Check for `null` before trusting the result.** A `null` in `role_ids` signals that role data was temporarily unavailable. It does not tell you that the group has no roles. Retry to distinguish it from an empty list.

5. **Make role changes in the admin settings.** Role attachment is managed there and is read-only on this API, so the data source reports which roles a group holds but cannot attach or detach them.